`get_weather` is a sample Claude API tool for strict tool use (`"strict": True` in Python). Its `input_schema` is an object with two string properties:

```python
"input_schema": {
    "type": "object",
    "properties": {
        "location": {
            "type": "string",
            "description": "The city and state, e.g. San Francisco, CA",
        },
        "unit": {
            "type": "string",
            "enum": ["celsius", "fahrenheit"],
            "description": "The unit of temperature, either 'celsius' or 'fahrenheit'",
        },
    },
    "required": ["location"],
    "additionalProperties": False,
}
```

Only `location` is required. The `enum` limits `unit` to two values, and `additionalProperties` is `False`. Claude's tool input follows this schema when the stop reason is `tool_use`.